# Worked example: routing four situations about Claude API user profiles

An engineer who advises several teams receives four situations in one week. Each concerns user profiles, the Claude API feature that lets Anthropic tell apart the traffic of end customers (the customers who use Claude through a company's product or platform).

**An internal tool.** The first team built an assistant that only the company's employees use, and asks whether to create user profiles. The engineer asks who the requests are for, since the need for profiles depends on that. Only the company itself uses Claude here, so the team can skip user profiles.

**An eligibility checklist.** The second team offers zero data retention (ZDR) to its end customers and has started drafting a process to check who is eligible. Anthropic has told this organization that its end customers apply to Anthropic for ZDR. The engineer has the team drop the checklist, because in that arrangement the organization doesn't check those customers itself.

**A program request.** The third team has an end customer who wants to use the Cyber Verification Program, an Anthropic program, through the team's platform. The engineer's answer is to send that customer a link to the Verification Portal.

**A safeguards offering.** The fourth team wants to make Enterprise Frontier Safeguards (EFS) available to its end customers. The engineer points to the condition: the organization accepts the EFS terms, and it can then offer EFS to those customers.